An offboarding workflow at a travel agency stores credential IDs in a spreadsheet and removes them when a vendor contract ends. It logs "already removed" whenever the answer is "not found".

For most deletions in the Claude Tag API, the Claude Enterprise-only beta for managing Claude Tag in Slack, that reading is right: repeating a `DELETE` is safe and returns `404` because the resource is already gone.

Bundle credentials, whose IDs start with `apc_`, have another possible cause. A credential's ID also returns `404` after a person replaces its secret in claude.ai. A stored ID can therefore stop working without the workflow having deleted anything. When the workflow gets `404` for a credential it has no record of deleting, it shouldn't mark the step complete on the status alone, and should check whether someone replaced the secret.